The keyboard shortcuts of the issue detail panel in Canopy, a JIRA-like app, are defined in the Canopy build plan in Anthropic's archived repository anthropics/riv2025-long-horizon-coding-agent-demo. There are seven, one key to close the panel and six letter keys for working on the open issue:

```
<keyboard_shortcuts>
  - Escape: close panel
  - E: edit summary
  - M: assign to me
  - A: open assignee dropdown
  - L: open labels dropdown
  - P: open priority dropdown
  - C: focus comment input
</keyboard_shortcuts>
```

M assigns the issue to the current user directly, whereas A opens the assignee dropdown.